A systems analyst at a state water board is asked to draw a diagram showing who can influence a staff member's Claude behavior. His first draft has two boxes, "Anthropic" and "us", and it can't explain why two colleagues see different values.

Claude for Government resolves every setting on its Config page through a chain of five levels, in this order:

1. The Anthropic default
2. The tenant
3. Tenant-wide group settings
4. The organization
5. Organization group settings

A value set at any level becomes the starting point for the levels below it. If the tenant replaces the Anthropic default, the organization starts from the tenant's value. The two group levels hold values for directory groups, which the identity provider pushes over SCIM. How values combine along the chain depends on each setting's fixed kind. His diagram needs five boxes.